Nadia runs a small research group and has heard that another team gets its weekly status drafted right in its channel. So far she has been copying threads into a document and summarizing them herself. She wants the assistant present where her group already talks.

The product for this is Claude Tag, and it is added to a channel as @Claude. Nadia adds @Claude to her group's channel and can then see what it is able to read there. For the weekly status, she also needs the team's tracker connected. With both in place, she sends one message in the channel to set up a routine, which is work that Claude runs on a schedule. Each week Claude then posts a draft digest in the channel for the group to correct.